Seeing Notion named among the things Claude can access is the sign that a Claude Tag Notion connector has gone live. To get that list, pick a channel that has the connector turned on, open a new thread there, and send `@Claude what can you access from this channel?`. A new thread is used because new threads pick up the connector on their own.